**`/etc/claude-code/managed-settings.json`**

`/etc/claude-code/managed-settings.json` is where Claude Code on Linux reads its managed settings, the administrator-deployed JSON that directs users to the Claude for Government sign-in. Placing the file requires root. Claude Code running inside Windows Subsystem for Linux (WSL) reads this same path inside each distribution. Claude Code is in early access in Claude for Government, and this setup needs version 2.1.336 or later.